Anthropic's Code Modernization Playbook describes two further benefits for teams working with agentic coding tools like Claude Code. The first is automatic edge case discovery and test generation, which the playbook says improve quality while reducing manual burden. The second is the ability to explore design alternatives quickly. It says this helps teams make better architectural decisions, because they can evaluate multiple approaches and understand the trade-offs before committing to implementation.